**Q: Who at my company do I ask for a Claude Tag API key, and where do they click?**

Ask your organization's primary owner. That person creates the key, an Enterprise Admin API key, in claude.ai under **Organization settings > API**. The direct address of that API settings page is https://claude.ai/admin-settings/api-access.

Be specific in your request about where the key has to come from. A key created in the Claude Console doesn't work with the Claude Tag API, so one that a colleague generates there won't help you. Mention which scopes you need as well: `read:claude_tag`, `write:claude_tag`, or both. The API is in beta and is available to Claude Enterprise organizations only.